**CLAUDE.md load order: a worked example**

CLAUDE.md instruction files load at two different times in Claude Code. Take a repository named `shop/` and a session started in `shop/api/`. At launch, three files load in this order:

1. `shop/CLAUDE.md`, the repository-wide instructions
2. `shop/api/CLAUDE.md`
3. `shop/api/CLAUDE.local.md`, your personal notes

A fourth file, `shop/api/tests/CLAUDE.md`, sits below the working directory. It loads later, once Claude reads, writes, or edits another file in `tests/`.